Amara, a product operations manager, wants to chart whether people hand Claude mostly pictures or documents. She has been matching uploads to conversation turns by eye in a spreadsheet.

Her organization's custom OpenTelemetry collector for Claude for M365 (Claude Enterprise or a direct-provider deployment) already has the link. The `agent.query` span, the root of each turn, carries one `file_upload` event per file attached to that turn, with three attributes:

* `file_id`: the same value as `file.upload.file_id` on that file's separate `file.upload` span, so the two can be joined.
* `mime_type`: the file's MIME type. It can differ from `file.upload.mime_type`, which records what the browser reported before the upload.
* `content_category`: `image`, `document` or `other`.

Grouping by `content_category` produces her chart. Every collector that receives spans gets these three attributes, whichever content categories it receives, including one where an administrator selected only some.